# `AgentDefinition` field names are camelCase (Python Agent SDK)

`AgentDefinition`, the subagent dataclass in the Python Agent SDK, spells its fields in camelCase, such as `disallowedTools`, `permissionMode` and `maxTurns`. The names map directly to the wire format shared with the TypeScript SDK. `ClaudeAgentOptions` differs: its equivalent top-level fields use snake_case, such as `disallowed_tools` and `permission_mode`. A snake_case keyword given to `AgentDefinition` raises a `TypeError` at construction time.

```python
from claude_agent_sdk import AgentDefinition, ClaudeAgentOptions

options = ClaudeAgentOptions(
    permission_mode="acceptEdits",  # snake_case
    agents={
        "code-reviewer": AgentDefinition(
            description="Reviews code changes",
            prompt="You are a code reviewer.",
            permissionMode="plan",  # camelCase
        ),
    },
)
```